Automating a creative task that has several steps, all the way from an initial concept to a finished asset, is one capability that fal describes in its Claude Marketplace entry. The automation is done with reusable skills. Users build such workflows with the Claude-powered creative agent on fal's generative media platform, which is named fal Agent.